**`videosdk-windows-dotnet-desktop-framework-quickstart`**

`videosdk-windows-dotnet-desktop-framework-quickstart` is the folder holding the Zoom Video SDK Windows samples covered by the Zoom plugin's UI Integration Guide. It contains four projects. `ZoomVideoSDK.Win32` is native Win32 with the Canvas API, and `ZoomVideoSDK.Wrapper` is the shared C++/CLI bridge. `ZoomVideoSDK.WinForms` is C# WinForms with Raw Data, while `ZoomVideoSDK.WPF` is C# WPF with BitmapSource.